**The `SkillVersion` object**

`SkillVersion` is the object returned by the Claude API's Create Skill Version endpoint (`POST /v1/skills/{skill_id}/versions`). It has six fields: `type`, which is always `"skill_version"`; `id`; `created_at`, an ISO 8601 timestamp of when the skill was created; `description`; `name`; and `skill_id`. An example 200 response:

```json
{
  "id": "id",
  "created_at": "2024-10-30T23:58:27.427722Z",
  "description": "description",
  "name": "name",
  "skill_id": "skill_01JAbcdefghijklmnopqrstuvw",
  "type": "skill_version"
}
```